# One Zoom RTMS stream in sequence

This timeline arranges checks from the RTMS runbook of the partner-built Zoom plugin (GitHub repository anthropics/knowledge-work-plugins) along the life of a single stream. The runbook treats RTMS as media ingestion that is backend-first, so each stage describes backend behavior.

**Before the start event.** No processing should be under way. A mock or media probe that sends media at this point should see it rejected. When a service handles media this early, the runbook's diagnosis is that session gating is wrong.

**The start event arrives.** Kickoff is one of `meeting.rtms_started`, `webinar.rtms_started` or `session.rtms_started`. In a probe, the start event should turn the pipeline active.

**The webhook is answered.** The handler returns `200` right away and leaves heavy work to run asynchronously. If a secret token is configured, it also verifies the webhook signature. Speed matters here because, according to the runbook, slow webhook responses can set off retries and duplicate stream attempts.

**The stream is running.** Media sent after the start should now be accepted. The integration tracks one active connection for each stream or session reference and handles heartbeat ping/pong as the protocol requires. The runbook states that an integration with no heartbeat handling gets unexpected disconnects.

**The connection drops.** The runbook asks for a reconnection strategy that has been implemented explicitly.

**A stop event arrives.** Stop events should deactivate the pipeline.